**Auditing keys that nobody configured**

A museum's audio-guide publishing agent uses six service keys. An intern typed three into the web console, a setup script added the rest, and nobody chose where in a request the keys may appear. A new maintainer wants to know what the defaults gave them.

For `environment_variable` vault credentials in Claude Managed Agents (beta), the answer depends on how each was created. The `injection_location` object controls whether the secret is substituted into headers, the body, or both. A create call that omits the object entirely enables both locations. Credentials created in the Claude Console enable header injection only, unless body injection was enabled in the Console form.

The scripted keys therefore have the wider scope. Passing `"injection_location": {"header": True}` in the Python create call matches the Console default, and the response reports the resolved `header` and `body` values.